`claude_artifact_comments_viewed` (object `ClaudeArtifactCommentsViewed`) is a compliance activity type in the Claude API, returned by `GET /v1/compliance/activities`. It records that a Claude artifact's comments were viewed. The record includes the string `claude_artifact_id` for the artifact. It can also include `claude_artifact_version_id`, an optional and nullable string that names the version of the artifact whose comments were served, when that version is known.